`MEETING_FAIL_AUTHORIZED_USER_NOT_INMEETING` is an error code returned by Zoom Meeting SDK v6.6.10 and later. It signals that a bot using an OBF (On-Behalf-Of) token, the credential that ties a bot to a user present in the meeting, tried to join before the authorizing user was there. The bot-authentication reference in the partner-built Zoom plugin (anthropics/knowledge-work-plugins) checks for it this way:

```javascript
if (error.code === 'MEETING_FAIL_AUTHORIZED_USER_NOT_INMEETING') {
```